**My manager is sure a shorter prompt will fix our slow Claude API tasks. I suspect the delay is somewhere else entirely. Should I argue, or test something different?**

Test the shorter prompt first. Someone who brings one specific idea for cutting Claude API latency should see it tried, without being steered away or handed a whole optimization procedure.

Your suspicion may be correct: the time can sit in a place the idea cannot reach. Demonstrate that with a measured number instead of an opinion. Time the current setup beside the shorter prompt in the same run, on the same tasks, from the same client, then show where the seconds go. If the difference falls inside the noise (the gap between two runs of the unchanged setup), report "can't tell", which is different from "no change".